**Handing a JWT to the Zoom Windows Meeting SDK**

A JSON Web Token reaches Zoom's Windows Meeting SDK inside an `AuthContext`, whose `jwt_token` field is set from the `c_str()` of a `std::wstring`. Beforehand, the app needs an `IAuthService` pointer from `CreateAuthService(&g_authService)`, a listener attached with `SetEvent`, and a token verified as non-empty. Every SDK call is tested against `SDKERR_SUCCESS`. The Zoom plugin in Anthropic's `knowledge-work-plugins` repository gathers these steps in its example function `AuthenticateSDK`, whose last SDK call is `SDKAuth`:

```cpp
AuthContext authContext;
authContext.jwt_token = jwt_token.c_str();

err = g_authService->SDKAuth(authContext);
if (err != SDKERR_SUCCESS) {
    std::cerr << "ERROR: SDKAuth failed: " << err << std::endl;
    return false;
}
```